**Q: When I initialize the Zoom Meeting SDK on Windows, where do the web domain and the language go?**

Both belong in the `InitParam` structure, declared as `tagInitParam`. The Windows reference in the partner-built Zoom plugin, in Anthropic's knowledge-work-plugins repository, shows `strWebDomain` with the value "https://zoom.us" and `emLanguageID` as an `SDK_LANGUAGE_ID` such as `LANGUAGE_English`. The structure also carries `strSupportUrl` for the support URL, `rawdataOpts` for raw data options and `obConfigOpts` for config options. These are the declarations of those five fields:

```cpp
const wchar_t* strWebDomain;        // "https://zoom.us"
const wchar_t* strSupportUrl;       // Support URL
SDK_LANGUAGE_ID emLanguageID;       // LANGUAGE_English, etc.
RawDataOptions rawdataOpts;         // Raw data options
ConfigurableOptions obConfigOpts;   // Config options
```

The string fields are typed `const wchar_t*` rather than `char*`.